The URL you call for Claude on Microsoft Foundry keeps the form `https://{resource}.services.ai.azure.com/anthropic/v1/*`, with your Foundry resource name substituted for `{resource}`, whether you authenticate with an API key or with a Microsoft Entra ID token. Those are the two supported methods. The model family can decide between them: when the deployment is one of the Claude Mythos models, go with Entra ID tokens.